A test set in `/eval-builder`, Claude Code's public beta command for evaluating `/code-review`, is a list of past pull requests to run the review on. Some of them introduced a bug that you fixed later. The rest are healthy, meaning they have no known bug. To build the set, tell Claude where you record incidents, or have it rely on Git history alone. Claude then finds up to three pull requests that introduced a bug, along with similar healthy ones.